**Hiding `/doctor` after turning off bundled skills**

If you switched off Claude Code's included skills and can still type `/doctor`, that is expected. The setting you used, `disableBundledSkills`, leaves the setup checkup typable. Two mechanisms will hide it. One is an environment variable named `DISABLE_DOCTOR_COMMAND`. The other is the `skillOverrides` setting, given an entry of `"doctor": "off"`. Either one is enough to hide the checkup.